Step four of a vendor's setup guide asked for credentials that Farah did not have, so work on her museum audio-guide assistant stopped. She had jumped straight into linking the Claude API app to the vendor's hosted exhibit-catalog tools.

Those tools come from a remote MCP server, which offers remote access to services and tools through the MCP protocol. Developers connect to one with the Anthropic MCP connector API. Two preparations belong ahead of the connection instructions. The first is reviewing the documentation for the specific server she wants to use. The second is ensuring she has the necessary authentication credentials. With both done, she follows the server-specific instructions that the vendor provides.

Because the server is run by a third party, Farah should also review its security practices and terms before connecting, and continue only if she trusts it.